**Writing test fixtures for our Inference hooks handler. Which shapes of `metadata` are worth covering?**

Cover three: the field missing entirely, the field present and empty, and the field holding keys your code has never seen. Your AI security server, the HTTPS service that gives verdicts for a Claude Enterprise organization, should handle all of them without failing.

In the prompt frame, `metadata` is a reserved extension map of string keys to string values. Today it's sent empty:

```json
{ "metadata": {} }
```

Require nothing from it. No verdict should depend on a particular key being there, and your validation shouldn't reject a request because the field is absent or because new keys appear.